Microsoft Foundry, Amazon Bedrock, Amazon Bedrock (bedrock-runtime) and Claude Models on Google Cloud (Google managed) have identical listings for Claude's search results feature. Each shows a single API, the Messages API, as Available with all models, and none has a Managed Agents entry. Through the Messages API, `search_result` blocks carrying your own text can be sent in a tool result or directly in a user message.